**Q: I run a help desk, and I figured Anthropic only pitches Claude in Microsoft Foundry for sorting incoming tickets. Is that all it's meant to do for support teams?**

Anthropic claims more than that. Its Claude in Microsoft Foundry page does list ticket triage, which is the sorting of incoming tickets that you describe, but it names two further jobs. One is handling on-demand complex inquiries using rich context awareness, and the other is handling multi-step support workflows. According to Anthropic, Claude does all three with conversational responses and a warm tone. Customer support is one of four use cases on the page, alongside coding, productivity and financial analysis.